`/matter-update`, a skill in Anthropic's litigation-legal plugin for logging new events on a matter, does not decide whether a development warrants a reserve or a disclosure. Its role is limited to surfacing the question about the matter's materiality classification, in words such as "this might push materiality — want to reclassify?" The answer comes from the user.